Members of a gym chain ask its Claude support chatbot the same few things all day: opening hours, class times and how to pause a membership. The developer notices that the HTTP service wrapping the chatbot makes a fresh API call to Claude for every one of them.

Caching in that service addresses the repetition. A real-time Claude support chatbot runs behind an API wrapper, for example one built with Flask or FastAPI, which accepts user input and returns the reply. Implementing caching there can make responses faster and cut down on API calls that are not needed.

The developer would add the cache as part of building the wrapper, so that work already done can be reused. It sits alongside two other characteristics that the service could have: Server-Sent Events for real-time streaming, and context retention for returning users.